Priya runs developer tooling at a logistics firm. She gave Claude Code a short list of approved models, yet an engineer showed her a session running on a model she had left off. The engineer had simply chosen "Default" in the `/model` picker.

Her list is the `availableModels` setting, the allowlist of named models that users can switch to. With the default prefix matching, that list on its own can leave the Default option on the account's runtime default model, whether or not the list includes it. When that default is a model Priya intends to restrict, she has two ways to close the gap. She can also set `enforceAvailableModels`, which extends the allowlist to the Default option, or she can block that model, for example with the `deniedModels` managed setting, which requires Claude Code v2.1.283 or later.